Companies that already own Snowflake, Databricks or BigQuery can run their Claude-driven data workflows on that existing platform, with no separate engine, according to Prophecy. The company directs this claim at data teams and IT, and it applies to everything run by Prophecy DataGPT, its plugin in the Claude marketplace.